# How Claude Code searches a repository for skills

Claude Code skills are folders containing a `SKILL.md` file that Claude follows. Inside a repository, the directory where a session starts anchors the search for them.

**The upward search.** At startup, Claude Code loads `.claude/skills/` from the starting directory and from every parent directory until it reaches the repository root. A developer who launches it in `packages/frontend/` therefore receives skills defined at the root as well as those defined in that package. Moving the session with `/cd` on v2.1.246 or later adds the project skills of the destination.

**Nested skills.** A skill at `<subdir>/.claude/skills/<skill-name>/SKILL.md` is called nested. Sessions started in `<subdir>` or below it load the skill. A session started above `<subdir>` can load it later, once Claude works on files there. The sandbox suspends that later loading: while the sandbox is on, and until a restart after it is turned off, touching files in the subdirectory doesn't bring its skills in. The remedy is to start Claude Code in the subdirectory or run `/cd` with its path. For a project's cloud threads, which threads load a nested skill should be checked separately.

**Worktrees.** A linked git worktree is an additional checkout of the same repository. When a session runs in one created with `--worktree` or `git worktree add`, the upward search stops at the worktree root. On v2.1.277 or later there is a fallback: if the worktree checkout has no `.claude/skills` directory at its root, Claude Code loads the main checkout's project skills instead.